Three contractors wrote the tools for a web agency's project assistant, and each had a naming habit. Repository tools ended up as `open_pr`, `listIssues` and `repo_commit_get`, while chat tools became `send_msg` and `channels`. No single word in the names ties either group together.

The assistant uses the tool search tool in the Messages API, with which Claude searches tool names, descriptions, argument names and argument descriptions, then loads the matches. Consistent namespacing helps it. When every name carries a prefix for its service or resource, such as `github_` or `slack_`, one search matches the whole group.

The developer renames the tools to `github_open_pr`, `github_list_issues`, `github_get_commit`, `slack_send_message` and `slack_list_channels`. A regex search input like the one below now matches all three repository tools, within the default of up to 5 results.

```json
{"pattern": "github_"}
```